The `modernize-assess` command in Anthropic's code-modernization plugin for Claude Code has two modes aimed at different audiences. Portfolio mode, started with `--portfolio <parent-dir>`, sweeps each immediate subdirectory of the parent directory and builds a heat-map that a steering committee can use to sequence a multi-year modernization program. Single-system mode examines one system under `legacy/$system`, with the goal of a fact-grounded brief that a VP of Engineering could carry into a budget meeting.